**Will `ant apply` write immediately when I press Enter?**

*First time using the Anthropic CLI for Managed Agents. I assumed "apply" pushes straight to the Claude API with no chance to back out.*

There is a confirmation step. This command prints the plan, then asks (y)es / (n)o / (d)etails before it creates or updates whatever differs:

```sh
ant apply agents/summarizer.md environments/cloud.yaml
```

The prompt needs a terminal. Without one, as in a coding agent's shell, `ant apply` prints the plan and exits, and it applies only when `--yes` is passed. For a coding agent that flag is the user's approval, so the agent should show the dry-run plan first and add `--yes` only once the user agrees. `ant apply` requires `ant` 2.18.0 or later.